Lucía coordinates cloud capacity for a video-rendering agency. The agency has set aside compute capacity for a busy month, and she wants to check on it. She also wants to follow up on an operation that a teammate ran in one of the cloud's zones.

The Google Compute Engine MCP server, listed as a plugin on the Claude marketplace, includes tools named for both needs. An MCP server is a server that offers Claude a set of tools. For reservations, it lists two:

```
get_reservation_basic_info
get_reservation_details
```

One is named for basic information about a reservation and the other for its details. For the zone operation, the list has a single tool:

```
get_zone_operation
```

All three appear in the tool list on the Google Compute Engine listing.